# How to recheck an output cap when moving an agent from Claude Opus 5.5 to Claude Fable 5.2

A per-turn limit on output tokens that suits one model may not suit the next. The figures below come from Anthropic's internal benchmark of about 130 repository tasks, run in a plain Claude API agent loop with one attempt each.

1. **Find out what your loop does at the cap.** In Anthropic's Opus 5.5 and Fable 5.2 runs, a turn that hit the cap ended the attempt. At 16,384 tokens that happened to 226 Fable 5.2 attempts, of which 20 passed anyway, and to 66 Opus 5.5 attempts, of which 1 passed. For Claude Fable 5.1 the count was 117, with 9 passes.

2. **Log turn lengths under a generous cap.** At 128,000 tokens, 303 of Fable 5.2's 17,750 turns (1.7%, counting canceled and rerun attempts) exceeded 16,384 tokens, and 7 exceeded 64,000. Opus 5.5 exceeded 16,384 on 0.56% of turns and peaked at about 61,000 tokens. Fable 5.1's share was 0.46%.

3. **Rerun your tasks at the old cap.** With 16,384 tokens, Fable 5.2 at `high` solved 19.5% in one run and 21.1% in another. Opus 5.5 at `medium` solved 58.2% and 57.0%, averaging 57.6%.

4. **Raise the cap and compare.** Fable 5.2 reached 77.4% at 64,000 and 78.2% at 128,000. Opus 5.5 recorded 75.6% and 68.9%. Each is a single run.

5. **Confirm truncation before blaming the cap.** No Opus 5.5 attempt was cut off at either higher cap, so the cap cannot explain its lower score at 128,000.

6. **Hold the grader constant.** Anthropic's results for these two models came from different versions of the grading code.